**How to wire `ShoppingAgent` into a host application**

These steps use the `shopping_agent_runtime` package from anthropics/commerce-agents, which runs the shopping agent on the Messages API.

1. Provide credentials. The default client reads `ANTHROPIC_API_KEY`, or a token and base URL, from the environment.

2. Construct the agent. Pass your `StorefrontBackend` as `backend`, the skills directory as `skills_dir`, and a `ShoppingAgentConfig` as `config`. Both `memory_store` (a `commerce_common.memory.MemoryStore`) and `client` (covered in `docs/deployment.md`) are optional.

```python
from pathlib import Path

from commerce_common.streaming import to_sse
from shopping_agent import ShoppingAgentConfig, ShoppingSessionContext, ShoppingSessionState
from shopping_agent_runtime import ShoppingAgent

agent = ShoppingAgent(
    backend=your_backend,
    skills_dir=Path("shopping-agent/skills"),
    config=ShoppingAgentConfig(brand_name="Your Store"),
    memory_store=your_store,
    client=your_client,
)
```

3. Keep one `ShoppingSessionState()` per session, because it holds provenance and cart state. Build a `ShoppingSessionContext` from the session and user IDs, then stream the turn and send each event through `to_sse`.

```python
state = ShoppingSessionState()
session = ShoppingSessionContext(session_id=sid, user_id=uid)
async for event in agent.stream_turn(messages, session, state):
    send(to_sse(event))
await agent.update_memory(messages, session)
```

4. Call `update_memory` once the reply is done, as the last line shows. Memory extraction runs on `memory_model`.

5. If your host has its own memory routes, read and delete through `agent.memory.store`. The attribute `agent.memory` is the deployment's `MemoryRuntime`. To add your deployment's `PresentationExtension`s to the tool array, use `extra_presentation_tools`.

6. Run `pytest shopping-agent/runtime-messages-api/tests`. The tests work without credentials, since they script the model with `commerce_common.testing.FakeClient`.